**A split test in a language-learning app**

Half of the learners in a Portuguese practice app get grammar explanations from one Claude model, and half get them from another. To keep the comparison fair, the developer sends an identical request to both, including the setting that controls thinking.

Matching requests do not guarantee matching treatment. On the Claude API, thinking is configured with the `thinking` field, and what is done with each value of that field is defined per model. One value sent to two models is therefore two cases, each with its own documented handling.

Before the test starts, the developer looks up the chosen `thinking` value in the thinking configuration rules once for each model. If the two models handle the value differently, that difference is recorded as one of the test's variables, or a value is chosen separately for each arm.